**Q: My team lead keeps a list of licenses for every dependency. What do I write down for Anthropic's Swift package for Apple Foundation Models?**

Write Apache 2.0. That is the license of `ClaudeForFoundationModels`, the beta Swift package that makes Claude available as a server-side language model in Apple's Foundation Models framework. Its source is at https://github.com/anthropics/ClaudeForFoundationModels. The license covers the package; the requests it makes are a separate matter, billed to your Anthropic account at standard API pricing. The dependency entry in `Package.swift` looks like this:

```swift
dependencies: [
  .package(url: "https://github.com/anthropics/ClaudeForFoundationModels.git", from: "0.1.0")
]
```